Changing an IAM role, the KMS key, a bucket setting, or an AWS organization policy after a successful test can get your Amazon S3 bucket refused later. So can another Anthropic organization's use of part of the setup, or of the AWS account if your roles have fixed names. Under Enterprise Frontier Safeguards (in beta), the first workspace save that selects your customer-owned bucket triggers a second verification, and the Claude Console shows any failures in a dialog. The checks it runs are the ones from **Test setup**.